Safety Cases in Enterprise Frontier Safeguards (EFS) on Amazon Bedrock are reports of possible misuse that need a response from whoever holds the bucket. When an end customer's Cases go unanswered and Anthropic also can't reach the platform that serves them, that end customer might lose access to the models that EFS covers. To ask for access back, the platform contacts its Anthropic account team.